The Intake & Assessment subskill is Subskill 1 of the Prior Authorization Review skill, a Claude Code skill in Anthropic's anthropics/healthcare GitHub repository that helps health insurance payers review prior authorization requests. In Step 2 it tells Claude to run three MCP connector calls concurrently: the NPI connector for provider verification, the ICD-10 connector for diagnosis code validation, and the CMS Coverage connector for coverage policy search. The reason it gives is that parallel MCP calls save time.